The ceiling an owner sets on what members may allow for a Connector's tools is returned by the Claude API as small objects that pair a tool with a permission:

```json
{"max_permission": "allow", "tool_name": "tool_name"}
```

`tool_name` is the tool's name, or `*` for the connector-wide default, and `max_permission` can be `allow`, `ask` or `blocked`. `GET /v1/organizations/connectors` collects these objects, for each remote MCP server it lists, in the array called `tool_policies`. This beta endpoint is open to Claude Enterprise organizations and closed to Claude Console organizations and those with HIPAA readiness enabled.